# Review comments on four proposed Claude Code projects

A developer proposed creating four projects. A project is an ongoing conversation where Claude coordinates related work by starting parallel threads, and the feature is in public beta on Pro, Max, Ultra, Team, and Enterprise plans. The reviewer approved two proposals and redirected two, noting that a project consumes the plan more quickly than one session would.

**Proposal 1: "Build what `docs/spec.md` describes."**
*Approved.* A build that exceeds one session suits a project, as a migration off a deprecated ORM would. The work breaks into threads that each handle a part. Ask Claude to remember early decisions so that they reach later cloud threads, and send spec changes and newly found bugs to the same conversation.

**Proposal 2: "Fix the flaky login test."**
*Change requested.* This is a single task that fits in a session. Start a cloud session yourself.

**Proposal 3: "Post a dependency report every Monday."**
*Change requested.* One task repeats on a schedule, and no conversation surrounds it. Create a standalone cloud scheduled task.

**Proposal 4: "Answer ongoing questions about our folder of contracts."**
*Approved, with one correction.* The draft planned to add a repository for the contracts, but for work that isn't code you upload the documents instead. Material you return to with new questions, whether contracts or a support-ticket export, suits a project. Look for each thread's write-up as a file in the project's **Context** tab.